The events team at a nonprofit moved their gala to a new venue during a hallway chat, and two days later their AI agent was still drafting invitations with the old address. Nobody had posted the change anywhere the agent could read it. Claude Academy's guidance for human-agent teams addresses this directly: make all the ways the team works open and shared by default. The working rule is that when a decision happens in a meeting or a direct message, someone posts it the same day. For an agent, anything that isn't written down and accessible doesn't exist. For this team, that means whoever settles a venue, date or vendor in person or in a DM writes it in the shared space before the day ends.